Automated safety monitoring for Claude can analyze data that is stored directly on customer-controlled infrastructure. When Anthropic described this capability at AWS re:Invent, only eligible customers could use it, as a public beta; availability in AWS AI Factories was still to come, and Claude Managed Agents sessions fell outside its coverage. The capability is Enterprise Frontier Safeguards, abbreviated EFS.